**Deprecated managed-configuration key names in Claude Desktop v1.40609.0**

Five older key names were deprecated in the managed configuration of Claude Desktop v1.40609.0 (2026-08-27), a breaking change listed for third-party (3P) deployments. Each stayed accepted until October 7, 2026, 12:00 PM Pacific Time.

- `inferenceGatewayHeaders` was replaced by `inferenceCustomHeaders`.
- `trustBootstrapLocalExec` was replaced by `trustBootstrapDelivery`.
- `enduserAttribution` was replaced by `endUserAttribution`.
- `isDxtEnabled` was replaced by `isDesktopExtensionEnabled`.
- `isDxtSignatureRequired` was replaced by `isDesktopExtensionSignatureRequired`.

After the cut-off, a renamed key's old name was to fall back to its fail-closed value or default.